Was your application built on Claude Opus 4.1, 4.5 or 4.6, and does it force status messages? During its upgrade to `claude-opus-5-6`, take that approach out and use progress updates instead. Anthropic's migration checklist for Claude Opus 5.6 phrases the step as replacing forced status messages with progress updates, and attaches it to those three older Opus models only.